**When is a Claude Console user created on Claude Platform on AWS?**

Creation happens at the first sign-in: Claude Platform on AWS provisions the Claude Console user just-in-time. The person arrives at `platform.claude.com` through a redirect, with a JWT that the AWS Console issued, and sees a Console limited to the Claude Platform on AWS organization. An **Account managed by AWS** indicator in the bottom-left of the sidebar marks such a session. All of this is triggered by clicking **Sign in** on the AWS Console's Claude Platform on AWS page.